A brewery-inventory forecasting tool has a dozen breweries paying for their own Claude requests. Its developer now wants refresh tokens and plans to send every brewery through approval again with a wider scope, assuming that each stored link will simply be upgraded in place. That assumption is wrong for Linked billing, a feature of the Claude Platform OAuth beta. A connection is the link between a customer's Claude organization and one of the app's user profiles. When a customer is already linked and the app adds `offline_access`, changing the scope from `billing:attribution` to `billing:attribution offline_access`, a new connection is made and it replaces the earlier one. The back end should therefore store the connection ID and OAuth tokens from the new code exchange in the brewery's record. The wider scope also needs **Offline access** turned on for the app.